At most 256 requests can be in flight from one Claude apps gateway replica to its upstream providers under default settings. Streams are included in that count from start to finish: a slot frees up only when the streaming response ends. Requests beyond the 256th wait inside the gateway. This number is the gateway's default limit on concurrent upstream requests, and the `BUN_CONFIG_MAX_HTTP_REQUESTS` environment variable changes it per replica.